A coding assistant runs a test suite in the background. When the tests finish, the app builds one `user` message that opens with the programmer's latest question and ends with the test output. The Claude Messages API answers with a 400 error: `` `tool_result` blocks must come before other content ``.

The test output is a late result, the async tools term for a `tool_result` block that follows the call's earlier `status: "running"` result. The API rejects a request in which other content comes before a late result. Because the question shares a `user` message with the result, the fix is a reorder inside that message: move its `tool_result` blocks ahead of the other content.

After the change, the message begins with the block holding the test output, with `status` set to `"completed"`, and the programmer's question follows. If the message holds several `tool_result` blocks, they all go first.